**Our test backend returns errors as `{"detail": "..."}`, so I assume that's Glean's official error format and my client can always parse `detail`. Safe?**

That is not safe. The enterprise-search skill's Glean API reference, in Anthropic's claude-tag-plugins repository, says Glean-compatible backends sometimes return `{"detail": "..."}` and that it should be treated as a backend convention, not part of Glean's spec. Real Glean's structured error body is the `ErrorInfo` object, `{"errorMessages": [{"source": "...", "errorMessage": "..."}]}`, returned for `403` and `422` on `/search`. Other 4xx responses, and all `/getdocuments` errors, have no published body schema and may be empty or plain text. A client that always expects `detail` would fail on those bodies.